**Planning an audit across three platforms: Claude API, Bedrock, Vertex. One script for all of them?**

Not quite. `drop_block_probe.py`, which replays captured requests to find thinking blocks invalidated by history edits, is first-party only and authenticates against `/v1/messages`. It handles your Claude API traffic, but captures taken on Amazon Bedrock or Google Cloud Vertex AI can't be replayed through it.

For those two platforms, send the requests with the account's own client and read `input_transformations` in each response. That array is where a dropped block is reported, as an entry of type `thinking_dropped`. Platforms that offer these betas use the same beta names but accept them differently, so check how each one takes the value. The check itself applies only to models with preserved thinking, such as Claude Opus 5.5.